An invention whose infringement could not be detected is usually worth more as a trade secret than as a patent, even when it would score high on strategic value as a patent. So detectability is to be flagged ahead of strategic value, and no PURSUE recommendation (proceed to prior-art search and attorney review) may be made on an undetectable invention until the trade-secret alternative has been addressed. That ordering is a guardrail that `/ip-legal:invention-intake`, a skill in Anthropic's claude-for-legal ip-legal plugin, sets for Claude.